**How many lines is too many for `SKILL.md`?**

*My Agent Skill's main file has crept up to roughly 800 lines, mostly tables and background detail. Should I trim it?*

Yes. The Agent Skills specification advises keeping the main `SKILL.md` under 500 lines and moving detailed reference material to separate files. The agent loads that entire file once it decides to activate the skill, while separate files are loaded only when required. You don't have to delete the tables and background. Relocate them, for instance to the optional `references/` directory, and point to them from `SKILL.md` with a relative path:

```markdown
See [the reference guide](references/REFERENCE.md) for details.
```

What stays in the main file is the instructions the agent needs for performing the task.